At month end, Hana from finance operations compares the spend logged by her company's agent service with what the company was actually billed, and the totals disagree. The engineers find no bug in their logging code.

The gap can come from how the Claude Agent SDK produces its figures. It computes `total_cost_usd` and `costUSD` locally, from a price table bundled when the SDK was built, unless a `modelPricing` table is in effect. Hana and the engineers have three causes of drift to check: pricing changed, the installed SDK version does not recognize a model the service uses, or billing rules apply that the client cannot model. Because these fields are client-side estimates in both the TypeScript and Python SDKs, they suit approximate budgeting only. Hana's reconciliation should rest on authoritative billing data, and no financial decision should be triggered from the SDK's numbers.